**Seeing a model change before it happens**

Noor administers an analytics agent built with the TypeScript Agent SDK. Analysts change models in the middle of a session, and she only notices afterwards by comparing log lines. She wants a record written while the old model is still in place.

The `PreModelSwitch` hook fires before a requested model switch takes effect. Its callback receives a `PreModelSwitchHookInput` with the strings `from_model` and `to_model`, a `requested_model` that is a string or `null`, and a `source` of `"command"`, `"picker"` or `"sdk"`.

```typescript
function logSwitch(input: HookInput) {
  if (input.hook_event_name !== "PreModelSwitch") return;
  console.log(`${input.from_model} -> ${input.to_model} via ${input.source}`);
  console.log("requested:", input.requested_model ?? "(null)");
}
```

The `source` values `"auto"` and `"resume"` do not appear here. They belong to `PostModelSwitchHookInput`, the input of the hook that fires after the session's model changes.